Customers don't depend on the app owner to end a link in the Claude Platform OAuth beta. Someone in the customer's organization who holds the Billing role or the Admin role can unlink the app. The owner has the same power from the other direction, through its organization or its back end. Afterward, the `disconnected` user profile shows which side acted in `last_revoked_reason.type`: an unlink by the customer's member appears as `revoked_by_admin`, and an unlink by the owner appears as `revoked_by_app_owner`. Those two reasons are listed as examples.